Shop Pay, Shopify's wallet, shares a limited set of details with Claude Duet once it is connected. For saved payment methods, Claude Duet can see the card type, the last four digits of the card or bank account, the nickname, and the expiration date. It can also see shipping addresses. Claude isn't given the full credit card number (PAN) or the full bank account number. Claude Duet is a research preview for Pro and Max plans in the US.